An e-ink menu board for a food truck displays Claude's daily specials, fetched over raw HTTP. The board stays blank even though the request succeeds, because the code grabs the first `text` field it meets and stops looking.

That first field is empty. In the Claude API's raw stream, sent as Server-Sent Events (SSE), `content_block_start` announces a block whose `content_block.type` is `text` and whose `text` is an empty string. The words follow in `content_block_delta` events:

```
event: content_block_start
data: {"type":"content_block_start","index":0,"content_block":{"type":"text","text":""}}

event: content_block_delta
data: {"type":"content_block_delta","index":0,"delta":{"type":"text_delta","text":"Hello"}}
```

To assemble the reply, the code takes `delta.text` from each `content_block_delta` event whose `delta.type` is `text_delta` and appends it. The type check matters because other delta types exist, such as `thinking_delta`, which carries its content in `delta.thinking`.